The founder of a small fitness app has no legal team, though she calls an outside attorney a few times a year. While setting up a launch review tool, she is asked who will use it day to day and needs to know which option describes her.

The cold-start interview of the product-legal plugin, in Anthropic's anthropics/claude-for-legal repository, offers three roles:

1. **Lawyer or legal professional**: an attorney, paralegal, or product-legal ops working under attorney oversight.
2. **Non-lawyer with attorney access**: a PM, founder, business lead or marketing ops person with an in-house or outside attorney to consult.
3. **Non-lawyer without regular attorney access**: someone handling it alone.

Because she has an outside attorney she can consult, option 2 fits. The answer feeds every skill's work-product header and output framing.